**Troubleshooting: Claude Code is not using my project instructions**

Claude Code can take project instructions from `CLAUDE.md`, which you write for Claude, or from `AGENTS.md`, a markdown file of project instructions written for AI coding agents.

**The repository has only `AGENTS.md`, and it is not being read.**
With an `AGENTS.md` and no `CLAUDE.md`, Claude reads `AGENTS.md` as the project instructions. Check your version first, because reading the file directly requires Claude Code v2.1.277 or later. In some sessions Claude can't read `AGENTS.md`. For those sessions, import it from a `CLAUDE.md` instead.

**The repository has both files, and the wrong set is being read.**
Open `/config` and look at the **Project instructions** setting. You can change it so that Claude reads both files, or so that it reads only `CLAUDE.md`.

**`CLAUDE.md` works at my desk but not in a script.**
See whether the script passes `--bare`. That flag turns on bare mode, which starts Claude Code without your CLAUDE.md, hooks, skills, custom commands, subagents, MCP servers or auto memory. The one exception is skills in a directory you pass with `--add-dir`. Bare mode is recommended for CI and scripted calls, so the missing file may be intended.

**Claude follows a preference that appears in neither file.**
It may come from auto memory, the notes Claude writes for itself from your corrections and preferences. Auto memory is the Claude-written counterpart to the CLAUDE.md you write. It is usually stored per git repository under `~/.claude/projects/` and shared across worktrees, so a note recorded in one worktree can apply in another.